**Q: Which workspace fields can show up as changed in the Compliance API feed? I'm writing a switch statement.**

Switch on the `type` of each entry in the `updates` array of a `platform_workspace_updated` activity, which GET `/v1/compliance/activities` returns when a workspace was updated. That `type` names the workspace field that changed and has twelve possible values:

- `allowed_inference_geos`
- `default_inference_geo`
- `display_color`
- `external_key_config_id`
- `inference_data_retention`
- `max_api_key_age_hours`
- `max_api_keys`
- `max_members`
- `max_oauth_apps`
- `name`
- `tag_count`
- `unspecified`

Include a case for `unspecified`, since it is one of the defined values. Keep this nested `type` separate from the activity's own top-level `type`, which is `platform_workspace_updated`.